Marisol runs a meal-kit delivery business. Her dashboard shows how many people signed up and how many left last month, but it cannot tell her why, and she has no time to phone customers one by one.

Perspective AI, a connector listed in the Claude marketplace, is made for this question. Its listing states the purpose as "Find out why customers subscribe, stay or cancel." Once the connector is added, Claude can design and field AI-moderated interviews with a company's customers, meaning conversations led by an AI interviewer. Claude can then read the themes that come out of those interviews along with the transcripts behind them. To start, Marisol needs a Perspective AI account, signs in with OAuth, and describes to Claude the question she needs answered, such as why subscribers cancel.